The words "no changes recommended" can make up the entire changes deliverable of `/claude-api cost-optimize`, the workflow for lowering Claude API spend. They apply when no lever, meaning no candidate way to cut cost, clears the ranking floor, the bar a lever has to pass to be put forward. The workflow counts this as a success and states it plainly. It does not manufacture a lever so that the report has a diff to show.